**Q: My Zoom Meeting SDK bot on Linux has no GUI, so I assumed I could skip anything X11-related. But the build fails with XCB errors. Surely those packages aren't needed?**

They are needed. In the common issues table of the Zoom plugin's `meeting-sdk/linux` skill, XCB build errors come from missing X11 libraries, and the solution is to install the libxcb packages. They appear among the development dependencies even though the Zoom Meeting SDK for Linux runs headless. On Ubuntu, the X11 and XCB entries in the skill's list are:

```bash
apt-get install -y libx11-xcb1 libxcb-xfixes0 libxcb-shape0 libxcb-shm0 \
    libxcb-randr0 libxcb-image0 libxcb-keysyms1 libxcb-xtest0
```

On CentOS, the list includes `libxcb-devel`, `xcb-util-image` and `xcb-util-keysyms`.